**When someone tells me their Zoom Phone integration fails, I figure the HTTP status code is enough to start with. Am I missing something?**

The status code alone falls short of what the Zoom plugin for Claude recommends. Its phone reference, among the questions to ask first, defines the exact failure as four things together: the HTTP status, Zoom's `code` and `message`, the endpoint or event name, and a sample payload. It also asks up front about account posture: whether a Zoom Phone license is assigned, whether the user is enabled, what admin permissions apply, and the site or queue scope. Both questions belong at the start, before any fix is attempted.